Productivity, marketing and creative work, development infrastructure, and security were the headings under which Anthropic sorted a set of new partner listings on November 4, 2026. Productivity covered Asana, Glean, monday and Zoom. Marketing and creative work covered AirOps, Runway and Webflow. Under development infrastructure stood Datadog and Netlify, while the group for securing code and systems held Chainguard, Checkmarx, Cyera, Rubrik and Tanium. All of them joined Claude Marketplace, Anthropic's catalog of partner agents and products.